"Deploying Claude Enterprise with Confidence: The five decisions that shape your rollout" is a course on Claude Academy. It teaches the person setting up Claude Enterprise for a company to make the configuration decisions that shape how Claude works for that organization. As the learner makes each decision, the course has them record it in a rollout plan, which they keep when the course is over.